The head of legal at a software company is choosing tools for the coming year, and her department is split into specialties. One lawyer negotiates sales deals, another advises the engineers on new features, a small group handles privacy and compliance, and two paralegals support lawsuits. She wonders whether a single tool was designed with all of them in mind.

The Legal plugin for Claude names its intended users. According to its marketplace listing, it is built for commercial counsel, product counsel, privacy/compliance teams and litigation support teams. Those four groups match her department one for one.

The plugin's functions span that range: `/review-contract` reviews contracts, the compliance-check skill examines a proposed product feature, and `/respond` drafts templated replies for data subject requests and discovery holds. Licensed attorneys should review all outputs, whichever group requested them.